`allowAllUnixSockets` and `enableWeakerNestedSandbox` are two options of Anthropic Sandbox Runtime (srt) that, set together on Linux, leave the namespace limit off. That limit is what stops a sandboxed command from creating a user namespace. The first option removes the seccomp helper from the chain, and the second rules out bubblewrap's `--disable-userns` fallback. The combined effect matches `allowNestedUserNamespaces`. The srt README warns that an application that takes its options from several sources should trust whoever may set those two as far as whoever may set `allowNestedUserNamespaces`.